The founder of a small architecture studio worries that Claude spending could run past what the firm planned. He asks his developer to put a cap in place, let him see all existing caps, and remove one later if it is no longer wanted.

The Claude API's beta Organization API handles spend limits through four endpoints:

```
POST   /v1/organizations/spend_limits
GET    /v1/organizations/spend_limits
GET    /v1/organizations/spend_limits/{spend_limit_id}
DELETE /v1/organizations/spend_limits/{spend_limit_id}
```

A `POST` to the base path sets a spend limit, and a `GET` on that same path lists the organization's spend limits. Adding a `spend_limit_id` narrows the request to one limit: `GET` retrieves it and `DELETE` removes it. With these four calls the developer can create the cap, show the founder the full list, and delete a single limit by its ID.